**Q: First time adding a GitHub repo to a Claude project. The codebase is big. Should I just select the whole thing?**

Start small instead. With Claude's GitHub integration, the recommended practice is to begin with a small subset of the codebase and see how Claude interprets your code. A project is a workspace in Claude where a set of chats share the same background documents, and its file browser lets you pick individual files and folders before you select **Add files**. You can widen the selection later: open the project, select the repository in your project knowledge, choose the files and folders you want Claude to read, and select **Update**. Repository content can be added only to a private project, meaning one you haven't shared with other people.